Mismatches between what a client's estate plan says and how accounts are actually titled, or who is listed as a beneficiary, need to come to an advisor's attention for review. One skill in the Claude for Financial Advisors plugin runs that comparison, looks back at taxes from the prior year, and is able to create CRM follow-up tasks. Anthropic calls it Estate and tax brief.